Slack, Box, Egnyte, Atlassian and Microsoft 365 are among the servers that come pre-configured for connecting a legal team's existing tools through MCP, the Model Context Protocol. Anyone who wants every supported category and option can find them in a file named CONNECTORS.md. These connections belong to Anthropic's Legal Productivity Plugin, whose README says it works best with such tools attached.